**Q: I've built plenty of token services, so I only need the claims. What goes in the JWT body for Zoom Cobrowse?**

The example in the Zoom plugin's Cobrowse SDK get-started guide, found in Anthropic's knowledge-work-plugins repository, puts six fields in the JWT payload: `user_id`, `app_key`, `role_type`, `user_name`, `iat` and `exp`. The `app_key` field is set to your SDK Key. The `role_type` field is 1 for a customer and 2 for an agent, and `iat` and `exp` hold the issue time and expiry time in seconds.

```javascript
const payload = {
  user_id: userId,
  app_key: SDK_KEY,
  role_type: roleType,  // 1 = customer, 2 = agent
  user_name: userName,
  iat: iat,
  exp: exp
};
```

The example signs this payload server-side with the SDK Secret and HS256.